# The end of a connect token's life in a Claude Enterprise MCP tunnel

Each install of an MCP tunnel stack includes a tunnel client, which reads a connect token at startup. In a planned replacement in Claude Enterprise, two tokens are active for a while: the new one that an Owner created and the old one that some installs still read. A leaked token is handled by the leaked-credential response instead, even on a research preview tunnel.

The overlap exists because revocation cuts off any install that depends on the revoked token. For that reason the old token stays active until every install has moved off it.

Revocation belongs to an Owner, meaning a user with the Owner or Primary Owner role. The Owner opens the tunnel's page from **Organization settings > Tunnels** in claude.ai, identifies the old token by the partial value shown as **Token**, opens its three-dot menu and selects **Revoke**.

That action changes what counts as a safe fallback on Helm installs where you create the token's Secret yourself. Before revocation, if the new pods don't become Ready, you set the old name in `tunnel.connectTokenSecret` again and apply that change. After revocation, the old Secret contains a revoked token, so don't roll back to any revision that names it.

Cleanup comes last. Every cluster that was given a new Secret still has the old one, and you delete it using the name you recorded from `tunnel.connectTokenSecret` when you switched. Where a secrets tool wrote the new token into the existing Secret, no new Secret was created, so this deletion doesn't apply.